**Claude desktop app version 20.35637.0 and role-based SSH limits**

Version 20.35637.0 of the Claude desktop app matters to organizations that limit Claude Science SSH connections by role. It concerns two groups: members of HIPAA organizations, and members who connect through a proxy that changes or removes standard browser headers. For them, earlier versions stopped applying the role-based limit when the standalone Claude Science app closed. They should move to 20.35637.0 or later once it's available. An Owner can turn off the **SSH** setting for the whole organization until they have updated.